Every message exchanged between an MCP client and server has to be UTF-8 text; Model Context Protocol revision 2026-07-28 states this at the MUST level. A message written in another character encoding breaks that rule. The format those UTF-8 messages follow is JSON-RPC, which MCP uses to encode its requests, responses and notifications.